A trailing `*` changes how `subject_prefix` works in a Claude API Workload Identity Federation rule: leave it off, and the value must equal the token's entire subject. Use this match field if the issuer always writes subjects in the same format. Build the prefix so it names your organization or project together with the branch or environment. GitHub Actions writes the subject in more than one format, so a rule for it can match on `claims` instead.